**Do I need separate commands for listing memory files and reading one? I expected something like `ls` and `cat`.**

No, one command does both jobs. In the Claude Cookbook tutorial "Memory & context management with Claude Sonnet 4.6" (May 22, 2025), the `view` command of Claude's memory tool works on directories and on files, and the path decides what comes back. Calling `view /memories` returns a directory listing:

```
Directory: /memories
- review.md
```

Calling `view /memories/review.md` returns the file's contents with line numbers. The tutorial's log shows the start of it:

```
   1: # Code Review: Multi-threaded Web Scraper
   2: 
   3: ## Issue
```

`/memories` is the directory where the memory tool stores Claude's notes, and `review.md` is the file from the tutorial's first code review.